**Small startup, never been through any Anthropic verification. How much of the Claude lineup is open to us?**

Fifteen of the 18 current Claude models are available to an organization that is not verified:

- **Fable (three):** `claude-fable-5-2`, `claude-fable-5-1`, `claude-fable-5`
- **Opus (six):** `claude-opus-5-6`, `claude-opus-5-5`, `claude-opus-5`, `claude-opus-4-8`, `claude-opus-4-7`, `claude-opus-4-6`
- **Sonnet (four):** `claude-sonnet-5-6`, `claude-sonnet-5-5`, `claude-sonnet-5`, `claude-sonnet-4-6`
- **Haiku (two):** `claude-haiku-5-5`, `claude-haiku-4-5`

The three you cannot pick are the Claude Mythos models. `claude-mythos-5-2`, `claude-mythos-5-1` and `claude-mythos-5` all carry Active status, but for verified organizations only. The restriction covers every current Mythos version, so an older number in that family does not get around it.